Two API keys on one Claude API request can be the result of an old per-request override that survived an upgrade to API version `2026-10-21`. In the Python, TypeScript, Go and PHP SDKs, the client's key now goes out as `Authorization: Bearer <key>`, and a second key placed in another header is sent alongside it without replacing it. The code to look for sets `X-Api-Key` on an individual request, for example Python's `extra_headers={"X-Api-Key": other_key}` or Go's `option.WithHeader("X-Api-Key", otherKey)`.